**Could a really strong orchestrator make up for using the cheapest model as its workers?**

Only slightly, judging by Anthropic's internal defect-search benchmark on Claude Managed Agents. With Claude Haiku 5.5 subagents at their default `medium` effort, mean F1 was 0.677 under a Claude Opus 5.5 orchestrator ($47 USD per run), 0.687 under Claude Fable 5.1 ($88 USD), and 0.716 under Claude Fable 5.2 ($85 USD). All three orchestrators ran at `high`. The same orchestrators with Claude Sonnet 5.5 subagents landed between 0.825 and 0.833, for $139 to $172 USD. Claude Haiku 5.5 subagents cut the bill, but even the best orchestrator left them far below the Claude Sonnet 5.5 pairings on this task.